**`retrieve`, `update` and `remove` on workspace members (Anthropic TypeScript SDK)**

`client.organization.workspaces.members.retrieve`, `update` and `remove` act on one member of a workspace in the Anthropic TypeScript SDK. All three take the user ID as the first argument, then a params object, and target /v1/organizations/workspaces/{workspace_id}/members/{user_id}. `retrieve` uses GET and `update` uses POST, and both return a `WorkspaceMember`. `remove` uses DELETE and returns a `MemberRemoveResponse`.

```
client.organization.workspaces.members.retrieve(userID, { ...params }) -> WorkspaceMember
client.organization.workspaces.members.update(userID, { ...params }) -> WorkspaceMember
client.organization.workspaces.members.remove(userID, { ...params }) -> MemberRemoveResponse
```